**Q: I figured I'd authenticate with an Anthropic API key to archive a Claude Managed Agents memory store on Amazon Bedrock. Where does the key go, and what host do I call?**

The example request for this beta endpoint uses AWS credentials instead. It goes to the regional host `https://bedrock.$AWS_REGION.amazonaws.com` and is signed with SigV4, the AWS request-signing scheme. With curl, three options do the work:

```bash
--aws-sigv4 "aws:amz:$AWS_REGION:bedrock" \
--user "$AWS_ACCESS_KEY_ID:$AWS_SECRET_ACCESS_KEY" \
-H "x-amz-security-token: $AWS_SESSION_TOKEN"
```

The first turns on signing for the `bedrock` service in your region, the second supplies the access key ID and secret access key, and the header carries the session token. Append the path `/anthropic/v1/memory_stores/{memory_store_id}/archive` to the host and use POST. An archived store can't be restored.